**Content blocks and deltas in a Claude API stream**

A response from Claude is made of content blocks, and a block may hold text, thinking or tool use. When the response is streamed, these blocks arrive as a series of events, and the receiving code should handle each kind of content in the way that suits it. In the Anthropic Python SDK, every event has a `type` attribute to branch on.

Two event types matter most for displaying output. An event whose type is `"content_block_start"` announces a new block, and `event.content_block.type` names its kind, for example `"thinking"` or `"text"`. An event whose type is `"content_block_delta"` carries a delta, meaning a small increment of content. The attribute to read depends on the delta's own type: a `"thinking_delta"` holds its content in `event.delta.thinking`, whereas a `"text_delta"` holds it in `event.delta.text`.

The following code logs each block's kind and gathers the two sorts of delta in separate lists. It iterates the stream object of the `messages.stream()` helper directly:

```python
thinking_parts, text_parts = [], []

with client.messages.stream(
    model="claude-opus-5-6",
    max_tokens=64000,
    thinking={"type": "adaptive", "display": "summarized"},
    messages=[{"role": "user", "content": "Analyze this problem"}]
) as stream:
    for event in stream:
        if event.type == "content_block_start":
            print("block:", event.content_block.type)
        elif event.type == "content_block_delta":
            if event.delta.type == "thinking_delta":
                thinking_parts.append(event.delta.thinking)
            elif event.delta.type == "text_delta":
                text_parts.append(event.delta.text)
```

Events can also be had without the helper. Adding `stream=True` to `client.messages.create()` yields a raw event iterator, consumed as `for event in client.messages.create(..., stream=True):`. That lower-level route leaves out the accumulation of a final message.